**Q: My alert on `runner_pool_restricted` never fired when our onboarding job pointed a new channel at a limited-access pool. Bug?**

It's expected. A restricted pool is a self-hosted runner pool that only some members may use, and the Claude Tag API (beta, Claude Enterprise organizations only) normally refuses to put a channel on one with `400` and `runner_pool_restricted`. Your onboarding request also set the Slack channel up, and in that case the `error_code` is `slack_channel_set_up_settings_refused` instead.

Have the alert watch both codes. Keep in mind that the setup code isn't specific to pools, since a reply mode refused during setup carries it too. To get the channel onto the restricted pool, ask an organization owner to move it in claude.ai.